The founder of a three-person consultancy wants an agent that reads project notes in Notion, checks tasks in Asana and looks at payments in Stripe. He has pencilled in weeks of work, expecting to hand-write forwarding code for each product.

Claude Managed Agents can reach services like these through MCP toolsets. A toolset points the agent at an external server that implements the Model Context Protocol, and the agent calls that server's tools without going through his application. The vast majority of public SaaS APIs, including GitHub, Slack, Linear, Stripe, Notion, Salesforce and Asana, either already have an MCP server or can be wrapped in one in an afternoon. Any of them is a good candidate.

His first step for each product is to look for an existing MCP server, and to wrap the API only where none exists.